A pace report has three parts, each computed from returned figures: the result so far, how much of the period has elapsed, and the average the remaining time must reach. The merchant agent in Anthropic's anthropics/commerce-agents repository produces one when the operator has stated a target in the conversation or one is held in `recall_memories`, and it is not to provide a target of its own. Seasonal patterns the operator has described are recalled before a swing is labeled unusual, and newly stated goals or patterns are stored with `save_memory` for later summaries. The `performance-insights` skill contains these instructions.